Where does the key go when defining a tool that your own host will execute for a Claude Managed Agents agent? It stays out of the definition entirely. The agent is given the tool's name and the shape of its input, such as a query and its variables; the authentication belongs to your orchestrator, the process that reads the event stream and handles each call.

```ts
// Agent template (TypeScript): no credentials here
tools: [{ type: 'custom', name: 'linear_graphql', input_schema: { /* query, vars */ } }]
```

A credential-free entry like this, marked `type: 'custom'`, is a custom tool declaration.